**When I ask a follow-up about a hotel that the Tripadvisor plugin already found, how is Claude supposed to keep track of which one I mean?**

By identifier. The tools in the Tripadvisor plugin for Claude operate on specific Tripadvisor location IDs or hotel IDs, which are the values that identify a particular place or property in Tripadvisor's data. The plugin's marketplace listing says that follow-up requests should re-use these identifiers to refine results accurately. Suppose you search for hotels in an area and then ask for photos or pricing for one of the results. Under the listing's guidance, that second request should carry the same hotel ID, and a refined search of the area should carry the same location ID.